**Each tool description we generate ends with something like "v3.2, built Tuesday". Harmless metadata, right?**

It's harmless only if that string never changes inside a conversation. On Claude API models with preserved thinking, such as Claude Fable 5.2 and Claude Haiku 5.5, every `thinking` block has a `signature` recording the system prompt, the `tools` and the messages that came before it. When a new build rewrites the version or date in a description, the tool has been re-rendered, and the API either drops the reasoning after the edit point or fails the request. Refreshed tokens and live listings cause the same break. Freeze both the description and the schema text of each tool for the life of the conversation, and replay what you originally sent.